**Helper script fields for MCP servers**

Three fields in the Enterprise Admin Console for Claude Desktop 3P point to scripts that supply secrets to MCP servers:

- **Headers helper script** supplies a header for a managed MCP server.
- **Client secret helper script** supplies an MCP server's confidential OAuth client secret.
- **Environment helper script** supplies environment variables for a local MCP server.

Each field takes the full path of a script installed on the device. The `managedMcpServers` schema describes the output that each of these scripts produces.